**How should I pick a polling interval for the Compliance API Activity Feed so that I never see a 429?**

Work from your total traffic rather than from one poller. The shared limit is 600 requests per minute for each parent organization, and it spans every `/v1/compliance/*` endpoint. Add up the request rates of all keys, all linked organizations, and all concurrent workers, then choose intervals that keep the sum below that limit. A standalone Claude Console organization has the same budget, shared across its Admin API keys.

A fixed schedule can't see what other callers are spending, so also watch the `anthropic-ratelimit-requests-remaining` response header. It shows the budget left in the current window, which lets your poller slow down before it reaches the limit.